**Which gets written first, the Activity Feed or the transparency log? And how long after an access do Access Transparency events show up?**

The log comes first, by a short margin. An Access Transparency event appears on the Compliance API's Activity Feed within 2 business days of the access. When the event becomes eligible to be served, Anthropic appends it to the transparency log (the beta, append-only signed record) and then serves it on the feed.

Two things follow. Because nothing enters the log until it is eligible to be served, the log never reveals an event early. And because the log is written before the feed serves the event, an entry can briefly exist in the log while the feed lacks it. That gap is expected and is not a discrepancy.